**`predefined_agents` and updates to a listed agent**

`predefined_agents` is the list, held by `subagents` and by `workflows` in an agent's `multiagent` block, that names other agents to hand work to. In Claude Managed Agents (beta), updating one of the named agents leaves these lists as they are. Every agent that lists it goes on referencing the same version as before. Delegating to the new version takes a second update, made on the listing agent, so that its list references the new version.